GDPval was run by Anthropic on August 2, 2026, for the Claude Platform guide "Optimizing for cost and intelligence." The benchmark grades knowledge-work deliverables against task rubrics, and this run drew 210 tasks from its released gold set. Each task got one attempt. Because a Claude model did the grading, the absolute scores may differ from published results.